Who keeps the screen captures and files produced while Claude controls a desktop? The developer does. They are taken and stored inside the developer's own environment rather than by Anthropic, because Claude Platform's computer use tool is a client-side tool. As for zero data retention (ZDR), the computer use tool is listed as eligible, and Covered Models are subject to restrictions.